When a policy field described in NVIDIA's `latest` OpenShell docs conflicts with the version that the Claude Managed Agents quickstart was tested on, the tagged pages win. The mismatch can arise because `latest` tracks whatever release is newest, while the quickstart in `anthropics/claude-quickstarts` is tested on 0.1.2. The matching pages are kept in the NVIDIA/OpenShell repository on GitHub, in the `docs/how-it-works/policies` directory at tag `v0.1.2`.